**Q: I'm replacing Docker with our in-house sandbox launcher, which inherits the parent process's environment by default. Does that matter?**

It matters a lot. In a self-hosted Claude Managed Agents (beta) sandbox, the agent's commands can read the worker's environment variables, so anything inherited is visible to the agent. Your spawn script's environment includes `ANTHROPIC_ENVIRONMENT_KEY`, which the `ant` poller sets. That key gives access to every session in the environment, so it has to stay out of the sandbox.

Turn off inheritance and pass these five names only: `ANTHROPIC_SESSION_ID`, `ANTHROPIC_WORK_ID`, `ANTHROPIC_ENVIRONMENT_ID`, `ANTHROPIC_BASE_URL`, and `ANTHROPIC_WORK_SECRET`. The last one is the work item's secret, issued for that single session, and the worker authenticates with it.